**Briefing: Claude in Apple's Foundation Models framework (June 9, 2026)**

**What was announced.** Anthropic's changelog on claude.com carried an entry dated June 9, 2026, titled "Call Claude from Apple's Foundation Models framework." It introduced a new Swift package that lets developers call Claude from that framework. The entry's one-line summary reads: "A new Swift package, in beta, puts Claude behind the same API as Apple's on-device model."

**How the entry is classified.** The changelog marks it with a Beta label. Its department field says Engineering, and its account type field says API.

**The interface.** The shared API is `LanguageModelSession`, the one that developers use in the Foundation Models framework for Apple's on-device model. With the package, a call to Claude goes through `LanguageModelSession` as well, so a developer who works with the on-device model uses the same API to reach Claude.

**Where it runs.** According to the announcement, the package works on five Apple operating systems, each at version 27:

- iOS 27
- iPadOS 27
- macOS 27
- visionOS 27
- watchOS 27

**Status.** The package was in beta when it was announced. That status appears three times in the changelog entry: in the label beside the date, in the summary line, and in the closing sentence that lists the supported operating systems.